The "Autocompact now defaults to 400k tokens" prompt in Claude Code can be closed without an answer. Doing so changes no setting, which means native 1M models on the default `auto` window compact near 400K tokens. You can change your answer later for the model you're using with either command:

```text
/autocompact 1M
/autocompact auto
```